**How much difference does it actually make whether the refusal is billed? I'd like one case priced both ways.**

Suppose Claude Opus 5.5 declines a request of 20,000 uncached input tokens before any output, and Claude Opus 4.8 then answers it in 1,000 tokens. Assume the input count is the same on both models. Prices are in USD.

The retry on Claude Opus 4.8 costs the same either way: $0.10 for 20,000 input tokens at $5 per million, plus $0.025 for 1,000 output tokens at $25 per million.

The refusal is what varies. When it is not billed, it costs $0 and the total is $0.125. When it is billed, 20,000 input tokens at $4 per million add $0.08, and the total is $0.205.